Tineo, when connected to Claude, supports four practical tasks around a trip: checking flight status, checking trip weather, generating packing lists and reviewing expenses. Tineo is a travel-planning service offered as a plugin in the Claude marketplace, and a Tineo account is required to use it. Its tools include flight_status_for_segment and generate_packing_list.